**Stacking several optimizations together seems like the payoff of latency testing on the Claude API. With partial funding, shouldn't that go first?**

Combinations come last. After holding back the final re-run's budget, spend what remains in this order and stop where it runs out:

1. Measurements from single requests, logs and counts, with caching first.
2. The quick first pass over the model configurations (each one a model, effort and thinking combination).
3. The first full eval pass of the configurations still in.
4. Their later passes.
5. Other changes measured alone on the eval, ordered by expected saving.
6. Combinations, meaning sets of changes switched on together.

A budget that ends at step 4 therefore leaves the single-change eval runs and the combinations unmeasured.